The `auto` permission policy in Claude Managed Agents (beta `managed-agents-2026-04-01`) is a setting under which a tool call can pause and wait for approval. On the agent toolset, `agent_toolset_20260401`, it is written as a `permission_policy` object inside `default_config`. The toolset entry below goes in the `tools` array of `POST /v1/agents`.

```json
{
  "type": "agent_toolset_20260401",
  "default_config": { "permission_policy": { "type": "auto" } },
  "configs": [
    { "name": "web_fetch", "enabled": false },
    { "name": "web_search", "enabled": false }
  ]
}
```